Two systems can both end up being read for one client household and report figures that differ by orders of magnitude. For that case, the estate-and-tax-brief skill in the Claude for Financial Advisors plugin from Anthropic instructs Claude to state that the conflict exists, keep the outlying system's numbers out of all tables and totals, and refrain from citing them as evidence. The name of this rule is the Magnitude-Conflict Convention.